# Questions and answers for admins: governing autonomous maintenance

These answers follow the Maintain stage of Anthropic's AI-native SDLC playbook, dated August 21, 2026.

**What limits Claude when a monitored metric breaches its control band?**
Detection is deterministic, and Claude is invoked only after a breach. The response tier determines what it may do, and tier boundaries are enforced from version-controlled config, with permissions and managed settings denying production access. Runbooks that the agent may trigger are approved in advance, a service owner triages and approves findings, and changes go through the normal PR review gate. Invocations, findings and triage decisions are timestamped in logs.

**Who can use Claude Security, the hosted scheduled scanner?**
The playbook lists it in public beta for Claude Enterprise organizations. An admin switches it on at claude.ai/admin-settings/claude-code. It also needs Claude Code on the Web enabled, the Anthropic GitHub App on target repositories (cloud-hosted github.com), premium seats for those who run scans, and Extra Usage with a spend limit.

**How should the spend limit be sized?**
Billing is on consumption at Claude Mythos 5 rates, so the limit should reflect repository size and count. It is set centrally, as are connected repositories and scan seats.

**Does Claude Security replace existing tools or ship fixes?**
It does neither. Static analysis and dependency scanning stay in CI, and the model-driven scan addresses context-dependent vulnerabilities they are not built to find. Fixes pass PR review and branch protection. Scan history is an audit record of what was found, fixed and consciously accepted.

**What record does Claude Tag leave?**
Claude Tag, then available in Slack, joins incident channels under its own identity as first responder, and anyone present can guide it. Channel history adds to auditability. Claude verifies through MCP that the metric is back at baseline, confirms in the thread, and writes the post-mortem to a version-controlled lessons file.